**Q: My team already uses a different chatbot. Since "AI Fluency for small businesses" is on Claude Academy, I figure we'd have to switch to Claude to take it?**

Switching isn't necessary. The examples in the course feature Claude, Anthropic's AI assistant, but learners are welcome to work with any language model or AI chatbot they prefer. The course gives a reason for this: the principles and skills it explores apply across different AI systems. Your team does need access to some language model, because the course involves practicing with one directly, but the chatbot you already use can fill that role while you follow examples shown with Claude.